A road maintenance analyst has a backlog of street photos in which every pothole needs to be marked before a model can learn from them. Marking them all by hand looks slow, and he asks whether Claude could be given tools for either manual or automatic marking.

Marking images this way is called annotation or labeling, and the Roboflow plugin for Claude lists tools named for both approaches. Four concern annotation, and two concern auto-labeling:

```
annotation_batches_get
annotation_batches_list
annotation_jobs_create
annotations_save
autolabel_start
autolabel_job_get
```

The annotation names cover getting and listing batches, creating jobs, and saving annotations. The auto-labeling pair is named for starting a run and getting a job. One detail matters when typing them: `annotations_save` begins with the plural, unlike the other three annotation tools. To obtain them, he adds Roboflow from the Claude marketplace with "Add to Claude".